**`--raw-output` strips quotes; `--format raw` is something else**

`--raw-output`, or `-r`, is the `ant` CLI flag that prints string results from the Claude API without their surrounding quotes, matching what `jq -r` does. It pairs with `--transform`, which selects a field by GJSON path. Despite the similar name, `--format raw` is a separate option that prints the response body's raw JSON bytes without auto-paginating.

```bash
ant models retrieve --model-id claude-opus-5-6 --transform type --raw-output
```